**`ai-answer-evidence-review`**

The `ai-answer-evidence-review` skill belongs to AI Search & SERP, the Automations.app plugin on the Claude marketplace (SERP means search engine results page). It audits an AI answer that has already been captured. The audit looks at three things: how the answer's claims align with its visible sources, the citation status, and uncertainty. While doing so, the skill does not treat the generated text as verified fact.